Every scope of the MCP server is available to whoever can start sessions of one particular agent in a self-hosted Claude Managed Agents deployment, as long as that agent's Keycloak user exists. The reason is that the user, though created with the usual steps for adding an agent, holds each scope's role so that the realm's handling of workload authorization grants can be tested. That agent is the test agent, and its user must be removed whenever testing ends.